A film production scheduler starts chats on `claude-haiku-5-5` and moves complex shoots to `claude-opus-5-5`. Its test asserts that the API reported nothing at all about earlier reasoning, and the developer wonders whether that assertion is safe across the move.

It isn't. On the Claude API, the `input_transformations` array (returned with the `thinking-binding-controls-2026-08-01` beta header) lists thinking blocks that were dropped or let through while invalid. After a model switch, entries with reason `model_binding_mismatch` or `organization_binding_mismatch` are expected, so a preserved-thinking test that demands an empty array fails even when the code is correct.

The reason that signals a fault is `prefix_binding_mismatch`: content before the block differs from what the block recorded. Filter on it, as in this Python SDK check:

```python
entries = response.input_transformations or []
mismatches = [
    entry for entry in entries
    if entry.type == "thinking_dropped"
    and entry.reason == "prefix_binding_mismatch"
]
assert not mismatches
```

This filter fits sessions that send `prefix_mismatch_behavior` as `"drop_block"`.